**Q: Our Claude org's Inventory list has gotten long. How do I find a specific plugin and change who gets it?**

In Organization settings > Plugins & skills (Claude Team and Enterprise plans), the "Inventory" tab lets you search by name or narrow the list with three filters:

- **Source:** Your organization, Organization library, or a specific marketplace
- **Audience:** who can use the item
- **Type:** skills or plugins

Skills that your organization manages are listed under Organization library.

Once you find the item, click the menu button at the end of its row. From there you can view details and files, see version history, and change default and group access. Items created by users are an exception for files: the tab shows only their metadata and sharing status.